Homeowners upload a year of electricity readings to a solar savings calculator, and the model writes and runs a little Python to estimate payback time. The feature was built on Claude Haiku 3.5. Its developer is moving it to Claude Haiku 5.5 and is checking whether the number-crunching part carries over untouched.

The running of code comes from the code execution tool, which a request declares by a dated version. This calculator declares `code_execution_20250522`, the Python-only version. Claude Haiku 5.5 accepts `code_execution_20250825` and later versions, so the older declaration needs an upgrade.

The developer changes the `tools` entry from `code_execution_20250522` to `code_execution_20250825` or a later version while setting `model` to `claude-haiku-5-5`. The same upgrade applies to code arriving from Claude Haiku 3 that uses the Python-only version.